Hard deadlines and legal obligations after an acquisition come authoritatively from two parts of the purchase agreement: the Required Consents schedule and the post-closing covenants section. That is the reasoning given for asking for the whole agreement first, from which Claude also pulls survival periods, escrow terms and earn-out provisions. The request is made during initialization of integration-management, a post-closing M&A tracker skill in the corporate-legal plugin of Anthropic's claude-for-legal repository.